Since the legal team set up its weekly launch scan, Sofia's company has added a product line and started selling in another country. As deputy general counsel, she asks whether the scan will take account of these changes by itself.

It will not. Launch Radar, the Claude Managed Agent template in anthropics/claude-for-legal, classifies risk using the calibration in the plugin configuration, which is the product counsel's record of how different kinds of launch should be treated. The README warns: "If your calibration is stale, so is the triage."

It names four kinds of change that need to land in the calibration before the radar can route on them: new product lines, new regulators, new geographies and new third-party dependencies. Sofia's two changes are on that list, so both belong in the calibration file, `../../product-legal/CLAUDE.md`.